A freelance consultant, Lena, takes on varied ThoughtSpot work: one client wants content placed in a web app, another wants API integration, and a third has general development questions. She wants to know whether a single add-on for Claude covers all three kinds of job or whether she would need several.

The ThoughtSpot Spottercode plugin in the Claude marketplace bundles three guidance components, one for each area. get-developer-docs-reference covers searching general ThoughtSpot developer documentation. get-rest-api-reference covers working with the ThoughtSpot REST API v2. get-visual-embed-sdk-reference covers embedding ThoughtSpot content in web applications with the Visual Embed SDK.

All three come alongside the plugin's Spottercode connector, which connects to spottercode.thoughtspot.app. Lena gets the whole set from the one listing by choosing "Add to Claude."